**Q: Is there a rule of thumb for permissions on nested endpoints in Claude Managed Agents on Claude Platform on AWS? I keep searching for actions named after events, credentials or memories and finding nothing.**

You find nothing because those actions don't exist. For sessions, vaults and memory stores, a sub-resource route (one nested below the parent's `{id}`, such as events, credentials or memories) borrows the parent's IAM actions. The HTTP method tells you which one:

| Parent | `GET` on a sub-resource | `POST` or `DELETE` on a sub-resource |
| --- | --- | --- |
| Session | `GetSession` | `UpdateSession` |
| Vault | `GetVault` | `UpdateVault` |
| Memory store | `GetMemoryStore` | `UpdateMemoryStore` |

So `GET /v1/memory_stores/{id}/memories` uses `GetMemoryStore`, and `DELETE /v1/vaults/{id}/credentials/{id}` uses `UpdateVault`. Environments don't follow this rule, since some of their work routes use `ProcessEnvironmentWork`.